**Setup checklist: is there an expiry step for Amazon S3?**

*Hello! First week with Enterprise Frontier Safeguards on Claude Platform. I've created the S3 bucket, the encryption key and the roles. I figure expiring the sealed data is my next chore, since the bucket is ours. Where do I start?*

You can cross that chore off. With an Amazon S3 bucket on Claude Platform, you don't set up any cleanup for Sealed Safety Data, the prompts, responses, and model reasoning that Enterprise Frontier Safeguards (in beta) keeps encrypted in Anthropic's format.

Anthropic does the deleting. It removes each object from your bucket once everything inside is past the retention period, which is up to 28 days after you send the request. Keep one caveat in mind: old versions and some objects stay longer than that.